A vineyard manager is scheduling harvest crews for the days ahead. She wants the general outlook, but she also worries about hail on ripe fruit, about when rain will arrive, and about the air her pickers will breathe.

Those look-ahead questions line up with the four forecast tools of the Vaisala Xweather plugin, which is listed in the Claude marketplace and gives access to real-time, forecast and historical weather for analysis and planning. `xweather_get_forecast_weather` is named for the weather forecast. `xweather_get_forecast_hail_threats` is named for hail threats, `xweather_get_forecast_precipitation_timing` for the timing of precipitation, and `xweather_get_forecast_airquality` for air quality.

Each name starts with `xweather_get_forecast_`, so the forecast group is easy to pick out of the plugin's 21 tools. According to the listing, the plugin is designed to support operational decisions based on observed and forecast conditions.